Read-only access to a crypto exchange from within Claude is what one Claude marketplace plugin offers: data can be queried, but the connection is limited to reading. The exchange is OKX, ranked among the largest crypto exchanges according to the plugin's own listing, and the plugin containing this OKX connector is called OKX-Global-ATK-Simple.